**Second workspace on a shared EFS bucket: objects keep arriving under `slab/`. Is that proof the new attach is live?**

No. When another workspace already sends data to the bucket, new objects don't show that this attach has taken effect. Ask your Anthropic account team before you send real traffic through the second workspace.

The object check works when the bucket has no other sender. After you attach a customer-owned bucket with the Admin API in Enterprise Frontier Safeguards (EFS, beta), you confirm the change by watching for new objects under `slab/` or `safeguards-data/slab/`, where Anthropic writes Sealed Safety Data. The API won't settle it for you either: the bucket's `active` status doesn't show that the attach has taken effect, and neither does reading the workspace back.